**`YUVRawDataI420` metadata and reference counting (Zoom Video SDK for Linux)**

`YUVRawDataI420`, the I420 raw video class of the Zoom Video SDK for Linux, describes each frame as well as holding its pixels. The Zoom plugin's Linux API reference in anthropics/knowledge-work-plugins lists `GetStreamWidth()`, `GetStreamHeight()`, `GetRotation()`, `GetSourceID()`, `GetTimeStamp()` and `IsLimitedI420()` as accessors, and gives the rotation values as 0, 90, 180 and 270. Three more methods, `CanAddRef()`, `AddRef()` and `Release()`, handle reference counting.

```cpp
virtual unsigned int GetStreamWidth() = 0;
virtual unsigned int GetStreamHeight() = 0;
virtual unsigned int GetRotation() = 0;  // 0, 90, 180, 270
virtual unsigned long long GetSourceID() = 0;
virtual unsigned long long GetTimeStamp() = 0;
virtual bool IsLimitedI420() = 0;

// Reference counting
virtual bool CanAddRef() = 0;
virtual bool AddRef() = 0;
virtual int Release() = 0;
```